On the Claude API, 403 Forbidden is narrower than its name suggests, and two access-related failures use other codes. Requesting a model that the organization cannot use normally yields a 404 `not_found_error`. Sending an `anthropic-beta` header value that the organization is not enabled for yields a 400 `invalid_request_error`. An error handler that looks only for 403 `permission_error` to detect missing access would therefore miss both situations.